**When another model finishes a turn that Claude refused, do I store its answer as a brand-new assistant message?**

No, append it. With Resumable Messages on the Claude API (beta, header `resumption-2026-10-08`), the response's `content` belongs in the same `assistant` message that holds the earlier part of the turn.

This takeover happens when the refusal's resumption type is `available_on_other_model` and your retry's `messages` ends in all the complete blocks of the turn, the refused response's complete blocks included. The other model's response opens with a `fallback` block. Afterward, send every complete block back exactly as you received it, keep the beta header on later requests, and never run tool calls from the refused response.